**We enabled Validate tool calls, yet I never saw an event when Claude looked up a user's past chats. Bug?**

That's expected. In Inference hooks for Claude Enterprise, the `tool_call` event sends Claude's tool calls to your AI security server before they run, but even with **Validate tool calls** on, it might omit some of claude.ai's own tools, such as those that:

* List, search for, or suggest connectors, plugins, or skills
* Suggest starting research or enabling web search
* Search for other tools
* Switch to a larger model
* End the chat
* Supply the user's local time
* Read the user's own past chats and saved memory

The calls and their results remain in the conversation. The next `prompt` event from it, if one occurs, includes them.